**I assumed files uploaded to the Claude Files API get cleaned up automatically once my request finishes. Is that right, and if not, how do I remove one in TypeScript?**

They aren't cleared when a request ends. A file persists until you delete it, or until its optional expiry if you set one at upload with `expires_in_seconds`. To remove a file yourself, give its ID to `client.files.delete`:

```typescript
import Anthropic from "@anthropic-ai/sdk";

const client = new Anthropic();

await client.files.delete("file_011CNha8iCJcU1wXNR6q4V8w");
```

The ID is the `id` value returned when the file was uploaded. Deleting is a free operation. With Anthropic TypeScript SDK 0.119.0 or later, the call goes through `client.files` and takes no beta header.